To have a self-hosted Claude Managed Agents worker in Python wait at least 10 seconds between memory syncs (beta) and log deletions without applying them, read credentials from `ANTHROPIC_ENVIRONMENT_KEY` and `ANTHROPIC_ENVIRONMENT_ID`, and make sure the working directory `/workspace` already exists. Run the worker as an asyncio task that `SIGTERM` or `SIGINT` cancels. The two memory settings are `memory_sync_interval=10` and `memory_sync_deletions="log_only"` on `EnvironmentWorker`.

```python
import asyncio
import contextlib
import os
import signal
from anthropic import AsyncAnthropic
from anthropic.lib.environments import EnvironmentWorker


async def main() -> None:
    key = os.environ["ANTHROPIC_ENVIRONMENT_KEY"]
    env_id = os.environ["ANTHROPIC_ENVIRONMENT_ID"]
    async with AsyncAnthropic(auth_token=key) as client:
        worker = EnvironmentWorker(
            client,
            environment_id=env_id,
            environment_key=key,
            workdir="/workspace",
            memory_sync_interval=10,
            memory_sync_deletions="log_only",
        )
        task = asyncio.create_task(worker.run())
        loop = asyncio.get_running_loop()
        for signum in (signal.SIGINT, signal.SIGTERM):
            loop.add_signal_handler(signum, task.cancel)
        with contextlib.suppress(asyncio.CancelledError):
            await task


asyncio.run(main())
```